**Q: I pasted the URL straight into my message to the agent, like you're supposed to, and `web_fetch` answered `url_not_allowed`. What did I miss?**

A second check is stopping it. Putting the URL in a user message satisfies the rule about URLs already seen in the session. `url_not_allowed` can come from networking: since October 7, 2026, a Claude Managed Agents cloud environment with `limited` networking has applied its `allowed_hosts` list to `web_fetch`, and a URL on a host the list doesn't match returns that error result to the agent.

Add the host to `allowed_hosts` and the tool can reach it. Weigh the side effect first, because the same entry also opens that host to the sandbox.